`issuer_id`, `target` and `workspace_id` link Anthropic's example Google Cloud federation rule, `gcp-inference-worker`, to other resources: an issuer (`fdis_...`), an Anthropic service account (`svac_...`) and a workspace (`wrkspc_...`). This Workload Identity Federation rule for the Claude API sets `oauth_scope` to `workspace:developer` and `token_lifetime_seconds` to 600.

```json
{
  "name": "gcp-inference-worker",
  "issuer_id": "fdis_...",
  "match": {
    "audience": "https://api.anthropic.com",
    "claims": {
      "sub": "104892101234567890123",
      "email": "inference-worker@my-project.iam.gserviceaccount.com"
    }
  },
  "target": {
    "type": "service_account",
    "service_account_id": "svac_..."
  },
  "workspace_id": "wrkspc_...",
  "oauth_scope": "workspace:developer",
  "token_lifetime_seconds": 600
}
```